Yusuf built a chat bot that lets engineers ask for a bigger AI allowance, and it relies on Anthropic's `spend_limit_increase_requests` endpoints. His company now sends inference through a Claude apps gateway, and he plans to point the bot at the gateway's host.

That part won't carry over. The gateway's admin API mirrors the conventions of Anthropic's Admin API, but it doesn't serve the `spend_limit_increase_requests` endpoints. Yusuf can combine two things the gateway does offer. The `admin.blocked_message` setting appends his text, such as a link to his own request form, to the `429` message a blocked developer sees. After approval, his bot raises that person's cap with a per-user override, here $750 per month in USD cents:

```bash
curl -sS https://claude-gateway.internal.example.com/v1/organizations/spend_limits \
  -H "x-api-key: $GATEWAY_ADMIN_WRITE_KEY" \
  -H "Content-Type: application/json" \
  -d '{"scope": {"type": "user", "user_id": "<OIDC sub>"}, "amount": "75000", "period": "monthly"}'
```